Tavily is a connector listed in the Claude marketplace, at claude.com/marketplace/plugins/tavily-connector. Its job is to give Claude real-time web access. The marketplace page carries the tagline "Connect your AI agents to the web" and offers an "Add to Claude" link for adding the connector.